Translating an attached `notes.txt` in a Claude Managed Agents (beta) session leaves two files: the untouched original and a translated copy at another path. The agent cannot overwrite the original, since uploads attached with `type: "file"` in the session's `resources` are mounted read-only under `/mnt/session/uploads/`. Modified versions always go to new paths. The directory that the agent works from, by default, is not the uploads folder but `/workspace`.